`getHistory()` is a method of the chat client in the Zoom Video SDK for Web, the object returned by `client.getChatClient()`. It returns the chat history for the current session as a list that can be iterated. Each message in the list exposes the author's name as `sender.name` and the text as `message`.

```javascript
const history = chatClient.getHistory();

history.forEach(msg => {
  console.log(`${msg.sender.name}: ${msg.message}`);
});
```